**Q: What does Anthropic's Admin API actually let me control? Just users, or the keys my apps use too?**

It covers both. Called with a Console Admin API key, the Admin API manages four things in the Claude Console organization where the key was created: members, invites, workspaces, and Developer API keys. Developer API keys are the ones your apps use to call Claude through APIs such as Messages. The Console labels them "API key".

One exception applies to the key. By default, sensitive actions such as inviting members can be performed only with a token that has the `org:admin` scope, a short-lived credential that acts as a person or a service account. The Admin API key itself can't call Claude.